**Q: I don't have a Bloomberg terminal at the moment. My understanding is that the initiating-coverage skill allows Yahoo Finance for estimates in that situation, but only as a fallback. Is that so?**

That is right, provided the other professional tools are also out of reach. The Task 3 valuation workflow of the initiating-coverage skill, in Anthropic's financial-services repository, names FactSet, CapitalIQ and Bloomberg as the preferred data sources for peer financials. Yahoo Finance and Seeking Alpha are listed for consensus estimates only if professional tools are unavailable, so access to FactSet or CapitalIQ would still take priority. For actuals, meaning reported rather than estimated figures, the workflow points to the companies' own 10-K and 10-Q filings.